A solar installer's quoting service, built in Go, has Claude explain estimates to homeowners. Its developer expects the move to Claude API version `2026-10-21` to be a single version bump with no edits to source files.

Anthropic's Go SDK first uses `2026-10-21` in version 2.0.0, and a new major version of a Go module has a new import path. The upgrade therefore takes two steps.

First, change each import of `github.com/anthropics/anthropic-sdk-go` and of its packages so that it starts with `github.com/anthropics/anthropic-sdk-go/v2`:

```go
// Before
import "github.com/anthropics/anthropic-sdk-go/option"

// After
import "github.com/anthropics/anthropic-sdk-go/v2/option"
```

Second, fetch the new module:

```bash
go get github.com/anthropics/anthropic-sdk-go/v2
```

Code that calls a Claude model numbered 4.6 or lower on Amazon Bedrock stays on its current SDK version, since Bedrock supports `2026-10-21` only for Claude 4.7 and later models.